Reporting analytics through the Zoom API's scheduling endpoints uses `scheduler:read:analytics` or `scheduler:read:analytics:admin`, and fetching a Routing Forms response ("get routing response") uses `scheduler:read:routing` or `scheduler:read:routing:admin`. In both cases the choice is between a scope with no suffix and one ending in `:admin`, rather than `:master`. The Zoom plugin's `granular-scopes.md` reference shows that pattern, along with the `scheduler:` prefix, for every Zoom Scheduler endpoint.